If SPIRE's tokens need a particular issuer value so that workloads can federate with the Claude API, the change is made in SPIRE Server's configuration. Anthropic requires both `iss` and `iat` on JWT-SVIDs, the signed JSON Web Tokens that SPIRE issues to workloads. Nothing has to be done for `iat`, which SPIRE adds by itself. The value of `iss` is whatever the operator puts in the server setting named `jwt_issuer`.